**Which beta string enables context editing?**

*I guessed something like "context-editing" for my Python app, but I'd rather not guess. What's the exact value, and where does it go?*

The name differs from the feature's: the beta header for context editing is `context-management-2025-06-27`. Context editing is a beta feature of the Claude API. In the Anthropic Python SDK, you enable it by calling `client.beta.messages.create` and listing that header in the `betas` field. A complete request with `claude-opus-5-6` looks like this:

```python
from anthropic import Anthropic

client = Anthropic()

response = client.beta.messages.create(
    model="claude-opus-5-6",
    max_tokens=1024,
    messages=[{"role": "user", "content": "Hello, Claude"}],
    betas=["context-management-2025-06-27"],
)
```

The call goes through the client's `beta` property, and `betas` takes a list.